**Reaching Claude models through Microsoft's platform**

*Our developers already work with Microsoft Foundry. I was under the impression that Claude models weren't reachable that way. Is that so?*

That impression is mistaken. Claude in Microsoft Foundry is the way to access Claude models through Microsoft Foundry, and it's one of Claude's developer tools. Take care not to confuse it with other Microsoft-related integrations that serve different needs. The Microsoft 365 connector links Claude to Outlook, OneDrive, Teams and other M365 services, while Claude in Excel and Claude in PowerPoint work inside those applications. When developers want the Claude models themselves by way of Foundry, Claude in Microsoft Foundry is the one to point them to.